**Q: We had to restore our database backup to roll back self-hosted Claude Managed Agents. I assumed the automatic deletion of idle session files could go back on as soon as the restore finished. Is that right?**

That's too early. The feature is called idle cleanup, and it removes a session's `/workspace` files after a set idle time. After any restore, it can delete files that you still need.

Leave it off until your usual idle limit has passed, counted from the restore. With a 7-day limit, for example, wait 7 days after restoring.

Check your release as well: if you now run 0.17.x or earlier, cleanup stays off until you upgrade again, even once those days have passed. When neither condition applies, copy the files that you want to keep before restoring the limit.